**Memo: where the money goes in a Claude model × effort search**

To: the team migrating our Claude app to a current model
Re: spending plan for the eval-driven cost search

The search walks a grid of model tiers by effort levels to find the cheapest configuration that meets our quality floor. Spending falls into four lines.

**Diagnostic.** Two of the three round-0 signals add no cost. Output-token share and turns per task can be read from the transcripts of the baseline repeats that we already ran to size the noise bar. The third signal, effort sensitivity, requires one or two cheap cells on the old model at another effort.

**Repeat runs.** The signals determine the allocation.

| Workload profile | Expected outcome | Repeats go to |
|---|---|---|
| Output-heavy, multi-turn, effort-sensitive | Winner near the top tiers' low-effort cells | Those low cells |
| Input-heavy, single-shot, effort-flat | Exception class where per-token price dominates; same entry cell, quick steps down | The bottom rows |

**Entry probe.** This line is bounded, since the first cell is the top tier at low effort, its cheapest setting.

**Top row before the first pass.** This line has no cap. Once a cell passes, it becomes the incumbent, and later probes go only to cells projected to cost less. Until then there is nothing to prune against, so each rightward step toward higher effort on the top row is cost-unbounded by construction. We accept that as the price of the regime probe, which tells us whether the eval is within the models' reach at all.